# Code review: a Python dispatcher for computer use calls

This handler was submitted for the Claude API's `computer_toolset_20260801` toolset, in which each desktop action is a separate member tool run by the application. `block` is a `tool_use` block as a Python dict, and `HANDLERS` is the application's own map of functions. The application halves its screenshots before returning them.

```python
def run(block):
    action = block["input"]["action"]
    return HANDLERS[action](block["input"])
```

**The action is read from the wrong place.** In this toolset, `input` has no `action` field and holds only the member's parameters. The member is the block's `name`, and the block also carries `"toolset_name": "computer"`.

**Switching to `name` alone isn't enough.** A custom tool in the request could also be called `type` or `wait`. Key the lookup on the pair, since `toolset_name` is the marker of a computer action:

```python
def find_handler(block):
    return HANDLERS.get((block.get("toolset_name"), block["name"]))
```

**Unknown members crash the loop.** A later toolset version can add members. When a call names a member that was withheld or never implemented, the caller should return a `tool_result` with `is_error: true` for that block. Every member starts enabled, so if this environment can't generate zoom images, disable `zoom` in `configs` instead of failing each call.

**Coordinates are not rescaled.** Values in `coordinate`, `start_coordinate`, and `region` are measured in pixels of the full-display screenshots returned, from the top-left corner, and a preceding `zoom` doesn't alter that. With half-size screenshots, double these values before touching the real display. The position that `cursor_position` reports must be in screenshot pixels too.